**Egress policy stays necessary after the driver's checks are in place**

An egress policy limits outbound connections and is enforced by the network of the container that runs the browser. Deployments of the browser toolset, in beta in the Anthropic Python and TypeScript SDKs, need one even with a URL policy and request interception working. Where a name resolves is invisible to the URL policy, and some browser requests are invisible to interception; the egress policy handles both gaps. Loopback inside the container remains unseen by any rules enforced from outside it.